Seeing a failure once, before scheduling, shows what a failed review looks like in the log. The Python scheduled repository reviewer recipe in the Claude Cookbook forces one by giving a fresh, full review too small a turn cap. The Claude Agent SDK raised `ResultError`, and the recorded output was this single line:

```
REVIEW-CYCLE-INCOMPLETE stage=induced subtype=error_max_turns reason=max_turns cost_usd=0.0032
```

No completion line follows, and the non-zero cost shows that the failed attempt still spent money. The cap that produces this outcome is `max_turns=1`.